A lawyer might gain time for legal judgment by offloading formatting and filing, a hiring manager might spend longer on candidate conversations once scheduling and feedback synthesis are handled, and a team lead might focus on tough calls while the explanatory deck gets produced. Anthropic gave these hypothetical cases to illustrate what its May 2026 data suggested: people assemble and structure information for acting on their expertise by using Claude Cowork.